A backend developer saw the words "all tests passing" in the final reply of a looping session, yet the loop carried on. He wants to know what counts as finished.

The ralph-loop plugin for Claude Code tests this strictly in `hooks/stop-hook.sh`. It reads `.transcript_path` from the hook input with jq, takes the last `"role":"assistant"` line of the transcript, and joins its text content into `LAST_OUTPUT`. Perl then extracts whatever sits between `<promise>` and `</promise>`:

```bash
if [[ "$COMPLETION_PROMISE" != "null" ]] && [[ -n "$COMPLETION_PROMISE" ]]; then
  PROMISE_TEXT=$(echo "$LAST_OUTPUT" | perl -0777 -pe 's/.*?<promise>(.*?)<\/promise>.*/$1/s; s/^\s+|\s+$//g')

  if [[ "$PROMISE_TEXT" = "$COMPLETION_PROMISE" ]]; then
    echo "✅ Ralph loop: Detected completion"
    rm "$RALPH_STATE_FILE"
    exit 0
  fi
fi
```

The check runs only when `completion_promise` in `.claude/ralph-loop.local.md` is non-empty and not "null". The extracted text must equal it exactly; then the state file is deleted and the script exits 0.